Keiko runs an agency on the Claude Team plan. Her developers built their plugin collection in a public repository on github.com, and she wants to hand those plugins to every member through the admin settings on claude.ai.

Organization sync is the feature for this, but it has a rule about visibility. On a Team or Enterprise plan, a marketplace repository (the one holding `.claude-plugin/marketplace.json`, which lists the plugins) must be private or internal when it's hosted on github.com or gitlab.com. Her public repository doesn't qualify as the marketplace, and the **Sync from GitHub** list shows private and internal repositories.

Keiko needs a private or internal repository to serve as the marketplace. The individual plugin sources it lists are governed by separate rules, which do permit public repositories on github.com, gitlab.com, or bitbucket.org.